# Worked example: a Claude calendar agent that checks before it books

A user asks: "Check what I have on Monday, March 30, 2026, then schedule a one-hour planning session that day that avoids any conflicts." The agent is written with the Anthropic Python SDK, uses `claude-opus-5-6`, and so far has one tool, `create_calendar_event`. With that tool alone it has no means of reading the schedule.

A new capability is a new entry in the `tools` array, with a `name`, a `description` and an `input_schema` (a JSON Schema for the arguments). This definition goes next to `create_calendar_event`:

```python
{
    "name": "list_calendar_events",
    "description": "List all calendar events on a given date.",
    "input_schema": {
        "type": "object",
        "properties": {
            "date": {"type": "string", "format": "date"},
        },
        "required": ["date"],
    },
}
```

Each tool request arrives as a `tool_use` block carrying the tool's name and input. A dispatcher branches on that name, and an unrecognized name yields an error dict:

```python
def run_tool(name, tool_input):
    if name == "create_calendar_event":
        return {
            "event_id": "evt_123",
            "status": "created",
            "title": tool_input["title"],
        }
    if name == "list_calendar_events":
        return {
            "events": [{"title": "Existing meeting", "start": "14:00", "end": "15:00"}]
        }
    return {"error": f"Unknown tool: {name}"}
```

Both results are hardcoded here. The program keeps calling `run_tool` and returning results while `response.stop_reason == "tool_use"`. The number of rounds follows from how the model splits the work, and the code holds no count of its own.

After the last round, the program locates the text block with `next(block for block in response.content if block.type == "text")` and prints its `.text`. A sample answer from `claude-opus-5-6` reports an existing meeting from 2pm to 3pm and a planning session booked for 10am to 11am.